**A conversation about labeling a new Agent Skill**

Two colleagues are looking at the top of a `SKILL.md` file, the main file of an Agent Skill for Claude.

**Ines:** I filled in the YAML frontmatter, but only partly. I was going to add a description later.

```yaml
---
name: PDF_Form Filler
description:
---
```

**Tomas:** Both `name` and `description` are required, and each has validation rules. This draft breaks rules in both. An empty description isn't allowed.

**Ines:** What's wrong with the name?

**Tomas:** It has capitals, an underscore and a space. Only lowercase letters, numbers and hyphens are accepted. It also has to fit within 64 characters, with no XML tags and no reserved words. Try `pdf-form-filler`.

**Ines:** For the description, could I wrap the trigger phrases in XML tags so that they stand out?

**Tomas:** No, XML tags are ruled out there as well. You get up to 1,024 characters of text without them.

**Ines:** Then "Works with documents" passes.

**Tomas:** It passes validation, but it's too vague to be effective. At startup, only the name and description of each Skill are pre-loaded, and Claude reads the rest of `SKILL.md` when the Skill becomes relevant. So be specific, include key terms, and say two things: what the Skill does and when to use it.

Ines makes the changes:

```yaml
---
name: pdf-form-filler
description: Extracts form fields from PDF files and fills them with supplied values. Use when the user needs to complete or update a PDF form.
---
```

**Tomas:** The first sentence gives the what, and the second gives the when. "PDF", "form" and "fields" are the key terms, and both values are well inside their limits.